**Call B finished before call A, and the session status is still `running`. Hold B's result or send it?**

Send it now. A Claude Managed Agents (beta) session with async tools, the mode in which the agent works while its calls are open, accepts tool results and confirmations in any order and while the status is `running`.

Holding answers back can stall you. The server can hold back a call until you answer others, so answer each call without waiting for more calls to appear.

One ordering rule exists, and it concerns a single call. When a custom tool call needs confirmation, its `user.tool_confirmation` must be sent before its `user.custom_tool_result`. The reverse order gets a 400 error.